**Q: Stuck on the cheapest, fastest effort level with Claude Opus 4.7 because response time is critical. Any tricks to get decent results?**

There are two, depending on the task. At `low` effort (set with `output_config.effort`), Claude Opus 4.7 is efficient but does best on short, scoped jobs. If the task has multiple sections, such as a release summary covering fixes, features and known issues, write an explicit checklist of the parts into the prompt.

If the task needs several reasoning steps and latency rules out a higher level, add targeted guidance such as:

```text
This task involves multistep reasoning. Think carefully before responding.
```

Treat that line as a fallback. Where latency allows, raising effort is the better fix for shallow reasoning on complex problems with Claude Opus 4.7.